**Q: I installed a Claude plugin on claude.ai that includes a remote MCP server, but Claude can't use its tools. Shouldn't installing be enough?**

Installing alone doesn't connect it. When a plugin lists a remote MCP server in its `.mcp.json` file, claude.ai chat and Cowork show that server under **Connectors** on the plugin's page. It works once you add or connect it there and sign in through the server's OAuth flow. Open the plugin's page, find **Connectors**, and complete that step.

If you're on a Team or Enterprise plan, an Owner adds the connector for the organization first, and members then connect with their own account.

Claude Code differs: it connects to the plugin's remote server directly.